Risk scores are easier to defend and act on when Claude Cowork is told what to weigh and asked to show its reasons. For accounts renewing within 90 days, that means naming product-usage trend, recent sentiment, and open executive commitments as the basis for a red, yellow, or green rating, then asking for the signal that drove each one. Add a request to publish the result as an artifact, a link leadership can open, and those pieces make up the renewal risk audit prompt.